# Questions and Answers: SDK Skills in the Zoom Plugin for Claude

These answers reflect `zoom-general`, the cross-product reference skill of the partner-built Zoom plugin in Anthropic's knowledge-work-plugins GitHub repository. It assigns plugin skills to common Zoom integration scenarios.

**Which skills build a bot that joins meetings?**
Meeting Bots, which join Zoom meetings for AI, transcription or recording, need `meeting-sdk/linux` and `zoom-rest-api`. Adding `zoom-webhooks` is optional.

**How does a team keep several native Meeting SDK apps consistent?**
Native Meeting SDK Multi-Platform Delivery aligns Android, iOS, macOS and Unreal implementations under one auth/version strategy. It uses `zoom-meeting-sdk` with the platform skills.

**Is there a Video SDK counterpart?**
Yes. Native Video SDK Multi-Platform Delivery has the same goal and uses `zoom-video-sdk` with the platform skills. Its platforms are Android, iOS, macOS and Unity.

**What is `zoom-apps-sdk` used for?**
Together with `zoom-oauth`, it builds apps that run inside Zoom meetings. It is the only skill listed for Immersive Experiences, meaning custom video layouts with the Layers API, and for Collaborative Apps, meaning real-time shared state in meetings.

**Does `zoom-apps-sdk` appear in Contact Center work?**
It does. Contact Center apps that handle engagement events and multi-engagement state combine `contact-center` with `zoom-apps-sdk`.

**Does a Virtual Agent bot on web and mobile need `zoom-apps-sdk` too?**
That skill is not listed for it. Delivering one campaign-driven bot flow across web and native mobile wrappers takes `virtual-agent` plus `contact-center`.